**Telling personal rules from project rules**

Nadia administers developer laptops at a small company. Two engineers get different behavior from Claude Code in the same repository, and she wants to know whether a loaded instruction file came from the project, from an engineer's own setup, or from somewhere else.

An `InstructionsLoaded` hook, which Claude Code runs when a `CLAUDE.md` or `.claude/rules/*.md` file is loaded into context, receives two helpful fields beyond the common input fields. `file_path` is the absolute path to the loaded file. `memory_type` is the file's scope: `"User"`, `"Project"`, `"Local"`, or `"Managed"`.

```json
{
  "session_id": "abc123",
  "transcript_path": "/Users/.../.claude/projects/.../transcript.jsonl",
  "cwd": "/Users/my-project",
  "hook_event_name": "InstructionsLoaded",
  "file_path": "/Users/my-project/CLAUDE.md",
  "memory_type": "Project",
  "load_reason": "session_start"
}
```

Nadia logs both fields on each laptop and compares the lists. The hook only observes and can't alter what loads.